`anthropic_service_account` declares a service account in Anthropic's Terraform provider (beta), and `anthropic_workspace_service_account` handles that account's membership in a workspace. A parallel pair exists for workspaces themselves: `anthropic_workspace` manages the workspace and `anthropic_workspace_member` manages its members. Other organization types include `anthropic_federation_issuer`, `anthropic_federation_rule`, `anthropic_federation_rule_workspace` and `anthropic_external_key`. On the Claude API these resources need an organization-level credential. An Admin API key covers only workspaces, workspace members and external keys among them, so it isn't enough for service accounts or federation.